**Handing an auth flow or event hook to the SDK after the 1.x upgrade**

A custom auth flow, transport or event hook built on `httpx` is a breaking point when a Claude API project installs `anthropic` 1.x for Python, as is any other `httpx` object exchanged with the SDK in either direction. One remedy changes the import wherever such objects are created or received:

```python
import httpx2   # was: import httpx
```

An application that would rather leave those imports alone places one call at the very top of its entry point instead, and that call is `httpx2.alias_httpx()`.